Only one of four compared Claude models defaults to `high` effort on the Claude API, and it is Claude Fable 5.2. The default is `medium` for Claude Opus 5.6, Claude Sonnet 5.6 and Claude Haiku 5.5. Only Haiku 5.5 has adaptive thinking (the model chooses how much to think, steered by effort) that isn't marked always on. Knowledge cutoffs divide them two and two: June 2026 belongs to Fable 5.2 and Haiku 5.5, October 2026 to Opus 5.6 and Sonnet 5.6.